**An agent that lost the tool servers defined with it**

Tomás runs an automated Claude Code job with `--strict-mcp-config` and passes his own agent definition on the command line. The definition lists MCP (Model Context Protocol) servers inline, yet on an older version the agent ran without them.

Claude Code 2.1.153 (May 28, 2026) changed this. From that release, `--strict-mcp-config` stopped stripping inline `mcpServers` from agent definitions that were passed explicitly, either with the `--agents` flag or through the SDK `agents` option. The same release made blocked subagent MCP servers surface a visible warning.

Tomás can run `claude --version` to check whether his installation predates 2.1.153, update if it does, and keep both the strict flag and his inline `mcpServers`. The change covered explicitly passed agent definitions.